**Q: Pulling usage and spend numbers on Claude Models on Google Cloud (Anthropic managed). Which role, which URL, which endpoints?**

Call the organization-level base URL, authenticate with Google Cloud credentials, and hold `roles/claude.admin`. No other predefined role grants the permissions that these endpoints need. Three reports are reachable this way:

- `GET /v1/organizations/analytics/usage` (beta; token and request counts)
- `GET /v1/organizations/analytics/cost` (beta; cost in USD)
- `GET /v1/organizations/usage_report/messages` (the legacy usage report)

The legacy cost report, `GET /v1/organizations/cost_report`, doesn't exist on this platform, so cost figures have to come from the analytics cost endpoint. An Admin API key won't authenticate any of these calls.